A translation bureau splits its work into two Claude Platform workspaces, one for manuals and one for subtitles. Its job router juggles a separate secret for each, and the developer would prefer one.

Personal and service account Developer API keys have a scope: one workspace or the organization. A workspace-scoped key works only in its workspace. An organization-scoped key works in several workspaces, those where its owner's role allows API use. In exchange, every Claude API request must name its workspace in the `anthropic-workspace-id` header:

```http
POST /v1/messages
Authorization: Bearer YOUR_API_KEY
anthropic-workspace-id: YOUR_WORKSPACE_ID
anthropic-version: 2026-10-21
content-type: application/json
```

The router keeps one organization-scoped key and sets the header per job. Admin API requests refuse that header, so it is left out of them.